**Q: We're on standard API rate limits. Doesn't that rule out a big port with the Claude Code Migration Kit?**

No, though it changes your schedule. The Claude Code Migration Kit README does warn about scale: a production-scale port can consume billions of input tokens inside two weeks. It separates the method from the timeline, however: "The process works at any rate limit — the calendar doesn't." At standard API limits you should expect to run the same migration steps, spread over more wall-clock time. So plan for a longer elapsed schedule, and keep that token volume in mind when you estimate a production-scale port.